Before signing off on a tool for the team's COBOL overhaul, an engineering lead at a utility company has a short checklist. He wants security addressed, a brief document for executives who will not read code, and some way to watch the work as it proceeds. The marketplace listing for Code Modernization, a Claude plugin for modernizing legacy codebases, names four included items. Security hardening covers his first concern, and a one-page report suits the second. Specialist agents are included as well. For following along, there is a live progress pane, which carries two qualifications: it is optional, and it is in early access. The early access label is attached to the pane, so he should record that status next to the third item on his checklist.